`stats` is a top-level object in the example response of Get Session Thread (Amazon Bedrock), an endpoint of the Claude API's beta Managed Agents interface. It reports three values for the retrieved thread: `active_seconds`, `duration_seconds` and `startup_seconds`. The example shows each of them as zero.

```json
"stats": {
  "active_seconds": 0,
  "duration_seconds": 0,
  "startup_seconds": 0
}
```